**Q: Claude Md Composer only deals with project and user CLAUDE.md files, right? Two levels?**

No, the count is four. The marketplace listing for the Claude Md Composer plugin says it keeps CLAUDE.md memory files organized across a 4-level hierarchy, written as enterprise → project → user → local. Project and user are the two middle levels of that sequence. Enterprise comes before them, in first position, and local comes after them, in last position. Organizing files across these four levels is one of the aims the listing gives for the plugin, together with keeping the memory files scannable and token-lean.